**Q: I can see our MCP tunnels in the Claude Console and open their details, but I can't change anything. I'm a developer on the org. Is this a bug?**

No, that is how the roles work. For MCP tunnels on Claude Platform (research preview), the developer role can view the **MCP tunnels** page and the details of each tunnel, but it cannot modify them.

Changes need the admin role in your organization. That covers creating tunnels, archiving them, rotating the tunnel token and managing the certificates registered on a tunnel. Either ask an organization admin to make the change or get the admin role yourself. Programmatic access has a further condition: the **Set up programmatic access** toggle appears during tunnel creation only if your role can manage federation rules.